**Where the TypeScript Agent SDK finds Claude Code**

To run an agent, the TypeScript Claude Agent SDK has to locate the Claude Code CLI, and it has two sources for it. First, there is the SDK's own bundled platform package. Second, a developer can name a specific file, for example a native install of Claude Code, by setting a path in the options. The option that carries this path is called `pathToClaudeCodeExecutable`.